A team that has judged a reported vulnerability to be a false positive, an accepted risk or a duplicate doesn't want it resurfacing after every scan. Claude Security (beta, Enterprise plans) prevents that: Claude recognizes a repeat report of the same issue, ties it to the closed finding, and leaves it closed. The decision is reversible whenever the user chooses to reopen it. To get this behavior, dismiss the finding with one of those reasons or another reason, and record the context in a triage note.